**Questions and answers: keeping the numbers right in breakdown-to-next-report**

Breakdown-to-next-report is the Claude for Manufacturing skill that passes a machine diagnosis from `breakdown-diagnosis` to `daily-production-report`. Two of its rules guard against wrong counts.

**Is the downtime record converted between the two skills?**
No. The diagnosis skill emits it in exactly the shape the report skill consumes, and no transformation step sits between them. The contract for that shape is `../../shared/contracts/downtime-record.md`. Breakdown-to-next-report calls this handoff the chain's whole risk.

**Why would a conversion be harmful?**
Downtime events already reach the report from the MES (manufacturing execution system) or historian export. The diagnosis record belongs in that log as a row; it is not a second feed. With differing shapes the report would have to reconcile two sources of downtime, and the skill says such a step "is exactly how a stoppage gets counted twice or dropped."

**What is the figures block?**
It is a required part of the output that lists counts together with the queries that produced them. It shows the asset's number of maintenance records, the number that carried usable notes, and the number of downtime events and minutes.

**Where do those counts come from?**
Each must be printed from a query run in the same session. The surrounding prose quotes the printed figure and does not retype it. The rules are in `../../shared/computed-figures.md`, which is to be loaded before any count is stated.

**Why be so strict in a summary?**
The skill's answer is that a chain summary is where a count most often drifts from the step that produced it.